"The Thinking Lever" is a session from Anthropic's Code with Claude event in San Francisco. Its premise is that adaptive thinking and effort controls give developers a new decision to make, namely how much Claude should reason for a given task. The session covers thinking budgets and effort levels, along with the tradeoffs in cost, latency and quality that come with that choice. A recording of the session is offered on its page on claude.com.